**Q: The report from our Claude API latency search lists a paid speed option as "not tried: above your cost limit". We had measuring budget left. Why wasn't it benchmarked?**

Leftover measuring budget doesn't unlock paid levers, because a budget for measuring is not a cost limit per task. In a measured latency search on a Claude API workload, paid levers are priced and described instead of measured unless someone has named a cost limit per task or said that speed is wanted at any price.

One exception exists: pairings that could stay within the limit are still measured. A larger model or a higher effort level also counts as paid, but it gets a quick first pass, since its cost per task is known only once it has run.